A podcast producer records interviews on Zoom with several hosts. She wants every host's files and the written text of each conversation collected in one archive, and she asks her developer which parts tend to cause trouble.

According to the rest-api skill of the partner-built Zoom plugin in Anthropic's knowledge-work-plugins repository, common forum questions about Zoom recordings and transcripts fall into three groups:

- downloading recordings, specifically `download_url` authentication and redirects
- bulk download across an account or across users
- getting transcripts, and transcription availability

Her project touches all three: each file has to be downloaded, the files belong to several users, and she wants the transcripts as well. The skill's answer pattern for this topic is to use webhooks to trigger downloads, and to follow redirects and keep the auth headers.